**From one repository to two: a Managed Agents lesson for Java developers**

Agents in Claude Managed Agents are persistent objects, created once and referenced by ID. A GitHub repository is attached at a different level: it is a resource of a session, handed over when `client.beta().sessions().create(...)` runs. The choice of repository is therefore made per session, in the session's creation parameters.

In the single-repository case, the builder names the agent and the environment, sets `asyncTools`, adds a vault by ID and adds the resource. The variables `agent`, `environment` and `vault` refer to objects that already exist.

```java
var session = client.beta().sessions().create(SessionCreateParams.builder()
    .agent(agent.id())
    .environmentId(environment.id())
    .asyncTools(BetaManagedAgentsSessionAsyncToolsEnabledParams.builder().build())
    .addVaultId(vault.id())
    .addResource(BetaManagedAgentsGitHubRepositoryResourceParams.builder()
        .url("https://github.com/org/repo")
        .mountPath("/workspace/repo")
        .authorizationToken("ghp_your_github_token")
        .build())
    .build());
```

Some jobs span more than one codebase, such as a change that touches both a client and its server. A session accepts several repositories for such work, and each one carries its own URL, mount path and authorization token. When they are prepared as a list, each params object passes through the factory method `SessionCreateParams.Resource.ofGitHubRepository(...)` before `List.of(...)` collects it.

```java
var frontend = BetaManagedAgentsGitHubRepositoryResourceParams.builder()
    .url("https://github.com/org/frontend")
    .mountPath("/workspace/frontend")
    .authorizationToken("ghp_your_github_token")
    .build();
var backend = BetaManagedAgentsGitHubRepositoryResourceParams.builder()
    .url("https://github.com/org/backend")
    .mountPath("/workspace/backend")
    .authorizationToken("ghp_your_github_token")
    .build();

var resources = List.of(
    SessionCreateParams.Resource.ofGitHubRepository(frontend),
    SessionCreateParams.Resource.ofGitHubRepository(backend));
```

The second snippet needs `java.util.List`. In it, `org/frontend` is given `/workspace/frontend` and `org/backend` is given `/workspace/backend`.